Vulnerability management, secure code review and incident response programs are the three areas in which enterprise security organizations can get outside help deploying Claude-integrated security solutions. When Anthropic launched Claude Security in public beta, it listed five services partners providing that help: Accenture, BCG, Deloitte, Infosys and PwC.